On Friday afternoon, a report lands in Slack with clear reproduction steps: a nightly data job drops rows. Everyone on Darnell's data engineering team is busy with other work, and he doesn't want the report to sit untouched.

Claude Tag can fix the reported bug and return a draft pull request, meaning a proposed code change opened for review, linked back to the thread. Provided the channel has a code connection such as GitHub, Darnell replies in the thread:

```text
@Claude in acme/data-pipeline, reproduce the bug in this thread, fix it, and open a draft PR. Done means CI is green and the PR links back here.
```

Naming the repository gets it cloned before work starts, and the last sentence gives the session a finish line to check itself against. The pull request appears under the Claude GitHub App and links back to the Slack thread.